A status page for a warehouse-robotics vendor's internal tools is refreshed by a shell job. For each project the job already holds the ID of its Anthropic workspace and wants the details of just that one. The developer goes through the `ant` workspace commands looking for a single-item fetch.

Workspaces in the Claude Platform Admin API are at `/v1/organizations/workspaces`, and the two tools list different operations for them. The SDK accessor `client.beta.organization.workspaces` (Python spelling) lists five methods: `create`, `retrieve`, `list`, `update` and `archive`. The CLI group `ant beta:organization:workspaces` lists four: `create`, `list`, `update` and `archive`, with no `retrieve`.

The developer can rewrite the step in Python and call `client.beta.organization.workspaces.retrieve`, or stay in the shell, list the workspaces and pick out the matching ID:

```bash
ant beta:organization:workspaces list
```

If the job passes `--limit` to this list, it caps the results.